`max_tokens`, the Claude API cap on one response's length, can cut off an agent's attempt at a task, and retrying such an attempt rarely helps. With the cap unchanged, most retries fail again. With the cap raised, the bill includes the wasted first attempt on top of the new one. For agentic work, the recommended setting is 64,000 from the start, or the 128,000 maximum when a single cut-off attempt is costly.